**What does "push-based" mean for Claude ticket routing? Who pushes what?**

The support ticket system does the pushing. In a push-based integration, your ticketing system (Zendesk, for example) sends a webhook event to your routing service, and that event is what triggers your code. The routing service, which wraps your Claude classification script, then classifies the intent of the ticket and routes it. So the sequence runs from the ticketing system, through the webhook event, to classification with Claude, and finally to routing. The alternative is called pull-based: there, your own code asks the ticketing system for the latest tickets on a schedule.